Twelve months is the age limit for fully retrieving templates and playbooks (OPERATIONAL), call transcripts and chat threads (CONVERSATIONAL), and background material (CONTEXTUAL). Should a whole category have nothing that recent, its single newest item still goes through, carrying a flag as potentially stale. Superseded content (STALE) never gets fully retrieved and is listed in the discovery report only for reference. These limits on deep fetch are the hard recency cutoffs in the discover-brand source ranking of the Brand Voice plugin by Tribe AI.